# Counting project chat messages in the Claude Enterprise Analytics API

A message in a project chat can surface in more than one endpoint of the Claude Enterprise Analytics API, and a late-November 2026 fix changed how many such messages are counted.

As described on November 23, 2026, the Get Chat Project Usage endpoint left out some messages in project chats. One example was a message sent after the chat moved into a Cowork cloud session, a sandbox where Claude runs code. A fix scheduled for November 24, 2026 was to count most of these messages in data for November 20, 2026 (UTC) and later, with no recount of earlier days. More projects could then appear, and `message_count`, `distinct_conversation_count`, and `distinct_user_count` could rise.

List User Activity was to change in the same way when filtered by `project_id`: more users could appear, `message_count` and `distinct_conversation_count` could be higher, and `last_activity_date` could be later.

This produces a result that looks like an error. A filter normally shrinks a count, yet a user's chat `message_count` can be larger with `project_id` than without it. In the unfiltered response, some of those messages count in `chat_cowork_unified_metrics.sessions.message_count` instead. As a made-up illustration, a user might show a chat count of 12 with the filter and 9 without it, with the missing messages counted under `sessions`.

The kind of project matters as well. On November 30, 2026, daily usage of the new projects experience became available at `GET /v1/organizations/analytics/projects`, in beta for Claude Enterprise organizations, while the classic project usage endpoint reports classic projects only. In the Compliance API's project endpoints, new-experience projects are recognizable by a `chan_` ID prefix and by `is_coordinated` set to `true`.